One skill, named `vm-cleanup`, makes up the listed contents of a Claude marketplace plugin for disk-full errors in Cowork session VMs (virtual machines) and Claude Code environments. That plugin's listing describes a phased cleanup of caches, temp files, build artifacts and `node_modules`. The `vm-cleanup` skill belongs to Vm Disk Cleanup, found at claude.com/marketplace/plugins/vm-disk-cleanup.